Amazon Bedrock has two model IDs for Claude Haiku 4.5, one short and one long.

```
Amazon Bedrock:                   anthropic.claude-haiku-4-5
Amazon Bedrock (bedrock-runtime): global.anthropic.claude-haiku-4-5-20251001-v1:0
```

The first belongs to the platform listed simply as Amazon Bedrock. The second belongs to the `bedrock-runtime` endpoint, which covers the InvokeModel and Converse APIs and uses Bedrock-style model IDs.